Blank log entries are puzzling the developer of a greenhouse irrigation advisor. Her PHP script asks Claude Opus 5.6 for a watering schedule and records the reasoning so she can tune her prompt. The schedule arrives, but `$block->thinking` is an empty string.

Showing thinking text is opt-in. On Claude Fable 5, 5.1 and 5.2, Mythos 5, 5.1 and 5.2, Opus 4.7+ and Sonnet 5+, the display setting defaults to omitted, which leaves the thinking text empty. To receive a summarized version with the Anthropic PHP SDK, add the `display` key beside the adaptive type (the mode in which Claude chooses when and how much to think):

```php
$message = $client->messages->create(
    model: 'claude-opus-5-6',
    maxTokens: 16000,
    thinking: ['type' => 'adaptive', 'display' => 'summarized'],
    messages: [['role' => 'user', 'content' => $sensorReport]],
);
```

The text she logs afterward is a summary of the thinking.